A museum's photo archive assistant tags whole albums in the background. In some sessions the curator gets the finished tags. In others the assistant says "Tagging is underway" and the program exits, because the developer treats every finished turn as the end of the job.

Async tools on the Claude Messages API give Claude two ways to wait for a running call. In Anthropic's Python tutorial, which uses `claude-opus-5-6`, Claude either calls the `wait` tool or ends its turn, and it might first say that the work is running. The loop must handle both.

When Claude calls only `wait` while a call is running, the tutorial's loop holds that call unanswered until a running call finishes or the time limit passes. When Claude ends its turn with a call still running, the loop waits up to 30 minutes and then sends the late result. It ends if nothing finishes in that time.